Does turning on retention for one Claude model leave requests to other models untouched? Within the same Claude API workspace, it does not. Retention is set at the workspace level and covers whatever models that workspace calls, not only the model that requires it. For a developer who accepts retention in order to use such a model, the route is to send those requests from a workspace that has 30-day retention enabled.